A Python service at a wind-farm operator follows an agent that reviews turbine logs, and every deployment kills the process mid-session. The developer wants the new process to pick up the same session and print only output that is new.

With Claude Managed Agents (beta), the process opens a stream, which buffers events, and lists the history inside it:

```python
with client.beta.sessions.events.stream(session.id) as stream:
    history = client.beta.sessions.events.list(session.id)
    seen_event_ids = {past_event.id for past_event in history}

    for event in stream:
        if event.type == "event_start" or event.type == "event_delta":
            continue
        if event.id in seen_event_ids:
            continue
        seen_event_ids.add(event.id)
        match event.type:
            case "agent.message":
                for block in event.content:
                    if block.type == "text":
                        print(block.text, end="")
            case "session.status_idle":
                break
```

The `event_start` and `event_delta` types are skipped because delta previews aren't enabled on this connection. Known IDs are skipped too, and each new ID joins the set. If the session has async tools, the service must also answer calls in the history that still wait for an answer.